A developer is watching a deployment helper built on Claude Managed Agents when the spot where he types messages suddenly turns into a question, **Allow tool call?** He wonders what triggered it, since he chose the `auto` policy and expected no questions.

In the terminal view of `ant beta:sessions connect` (ant CLI version 1.32.0 or later), the input line changes to that prompt whenever a tool call is waiting for approval. Two policies can lead there:

- `always_ask`, under which a tool call waits for approval
- `auto`, when the server reaches no determination about the call

His prompt is the second case: the server did not decide, so the decision falls to him. The status bar also indicates that the session is waiting for approval. He answers by selecting **Yes**, **No**, or **No, and tell the agent why**.